The Zoom plugin, kept at `partner-built/zoom-plugin` in Anthropic's `knowledge-work-plugins` GitHub repository, is a Claude plugin for planning, building and debugging Zoom integrations. Its Video SDK skill includes a Flutter guide that outlines four high-level scenarios for Zoom Video SDK Flutter apps. They are a custom mobile collaboration room, a telehealth or support session app, a live class or cohort experience, and an event companion app.